**Checklist: what a transparency log verifier must supply for itself**

Verifying the Access Transparency transparency log (beta, read through the Compliance API) means checking Anthropic's responses against values that you control. The log is an append-only record of access events, and a checkpoint is the signed statement of its origin, size and root hash. Review a verifier against these four items.

1. **The organization UUID comes from the Claude Console.** Copy it from the Organization page at `platform.claude.com/settings/organization`. The Activity Feed serves an identical value as `organization_uuid`, and copying it from there is still wrong: the UUID is what marks a checkpoint as yours, so the API being verified cannot be where you get it.

2. **The origin is built locally.** Form it as `axt.anthropic.com/<organization UUID>` in your own code or configuration, and never take the expected origin from an API response.

3. **The last verified checkpoint survives between runs.** Write it to durable storage. Without it, a run can only show that the log is consistent today. With it, each run extends the claim to "consistent since you started watching." Schedule the run at least once a day; an hourly schedule is reasonable.

4. **Proof responses are checked.** `GET /inclusion` returns a proof that one event is in the log, and `GET /consistency` returns a proof from your saved checkpoint to the latest one. Both exist for convenience. Verify the hashes they return against a signed checkpoint, and you never need to trust their output. Because checkpoints, tiles and entry bundles match the C2SP tlog-tiles wire format exactly, a verifier can also fetch hash tiles and compute any proof on its own.

A verifier that fails item 1 or 2 lets the server define which log counts as yours, and one that fails item 3 has no earlier history to compare against.